A developer who wants another model to take over when the requested model refuses can have Claude Platform perform that handover on the server. This works with the Fable models `claude-fable-5`, `claude-fable-5-1` and `claude-fable-5-2`, the Mythos models `claude-mythos-5-1` and `claude-mythos-5-2`, the Opus models `claude-opus-5`, `claude-opus-5-5` and `claude-opus-5-6`, and the Sonnet models `claude-sonnet-5-5` and `claude-sonnet-5-6`. Both the Claude API and Claude Models on Google Cloud (Anthropic managed) carry it in beta. The feature is called server-side fallback, and its beta header is `server-side-fallback-2026-07-01`.